**Retrying a task that died on a crowded laptop**

With a video editor and dozens of browser tabs open, Jamal, who builds websites for small shops, dispatched a Claude Code background session to fix a contact form. It failed before starting, and its row said `possibly low memory — free some up and retry`. His instinct was to delete the row and type the task again.

Agent view, the research-preview screen opened with `claude agents`, lets him retry from the existing row:

1. Free up memory on the host, for example by closing the video editor.
2. Press `Enter` on the failed row.
3. Press `Enter` again if the footer asks.

The supervisor, the process that runs background sessions, then starts a new process for that session. The note is a hypothesis about the cause, so low memory is suspected but unconfirmed.